A bakery owner in Wellington wants an AI assistant to help with her books, but she expects the usual trouble: totals in American dollars and a year that ends in December. Anthropic's Small Business plugin, in the knowledge-work-plugins GitHub repository, has a plugin-wide rule for this in `small-business/shared/currency-and-locale.md`. The rule covers currency, country and financial year. It applies to every skill in the plugin that emits an amount, a date in prose, or a period such as "this quarter" or "year to date."

The rule states that the plugin is global. Nothing it emits assumes US dollars, a calendar-year business or US tax law unless the business context, the stored block of facts about the business, says the business is in the US. The baker's output is governed by her stored country, currency and financial year end.